`bedrock`, `aws`, `vertex` and `google_cloud` are the cloud-platform extras of the Anthropic Python SDK. An extra is an optional add-on named in brackets after the package name. `bedrock` adds Amazon Bedrock, `aws` adds Claude Platform on AWS, `vertex` adds Claude Models on Google Cloud (Google managed), and `google_cloud` adds Claude Models on Google Cloud (Anthropic managed). Microsoft Foundry is the exception, because the base package includes its support.

```bash
pip install "anthropic[bedrock]"
pip install "anthropic[aws]"
pip install "anthropic[vertex]"
pip install "anthropic[google_cloud]"
```